`ingest` is the IAM role through which Anthropic writes your Sealed Safety Data under the `slab/` and `media/` prefixes of an Amazon S3 bucket that you own. A separate role, `read`, reads under `slab/`, `media/` and `slab-manifest/` and lists those three prefixes. Both are among the seven roles created for customer-owned storage, the Enterprise Frontier Safeguards (EFS, in beta) feature that keeps a workspace's Sealed Safety Data in your cloud account.